**Runbook: watching a Claude message batch while it runs**

This runbook is for whoever is on call for a job that uses the Message Batches API through the Anthropic Python SDK. A batch is a group of Messages API requests that Claude Platform processes asynchronously, so its progress has to be checked by asking.

**Checking status.** Fetch the batch by its ID, pause, and repeat until `processing_status` reads `"ended"`:

```python
import time
import anthropic

client = anthropic.Anthropic()

def wait_for(batch_id):
    while True:
        batch = client.messages.batches.retrieve(batch_id)
        if batch.processing_status == "ended":
            return batch
        print(batch.processing_status, "processing:", batch.request_counts.processing)
        time.sleep(60)
```

**Reading the counters.** The `request_counts` field on the retrieved object summarizes the requests. While the loop runs, `request_counts.processing` is the number to log. Once it exits, report `request_counts.succeeded` and `request_counts.errored`. The status `"ended"` says that processing is over, and the counters say how it went, so look at both before declaring the job healthy.

**When to worry.** Most batches complete within 1 hour, but processing can take as long as 24 hours. A batch that is still running after three hours is slower than usual and still inside the limit. Any timeout placed around `wait_for` should allow for the 24-hour maximum.

**If the collector was down.** A finished batch does not need to be read immediately. Its results remain available for 29 days after the batch was created, so a collector that is repaired the next morning can still fetch them with the saved batch ID. That period runs from creation, so time spent processing counts against it.